A startup making menu-translation software has cloud credits to spend and hasn't decided where. Its pipeline depends on Claude returning each dish as JSON in a set shape, and the founder doesn't want the choice of provider to put that on experimental footing.

The capability is structured outputs, and its status is stable on every one of these platforms:

- the Claude API
- Amazon Bedrock
- Amazon Bedrock (bedrock-runtime)
- Claude Platform on AWS
- Claude Models on Google Cloud (Anthropic managed)
- Claude Models on Google Cloud (Google managed)
- Microsoft Foundry

That gives three routes on AWS, two on Google Cloud, one on Microsoft's side, plus the Claude API directly. The startup also needs to pick a model that supports structured outputs, for example `claude-sonnet-5-6` or `claude-opus-5-6`.